# A file-by-file tour of a plugin with nothing in `components`

Suppose an inventory job reads a plugin version through the Plugins API for Claude Enterprise and finds an empty `components` list next to `reach: privileged`. The `reach` field summarizes how far a version extends onto members' machines and beyond. Downloading the version's files explains the pairing.

| File in the version | How `reach` treats it |
| --- | --- |
| `monitors/monitors.json` | A monitor, which is a background command that keeps running during a session |
| `.lsp.json` at the plugin's root | An LSP (Language Server Protocol) server |
| One file in `workflows/` at the root | A workflow, which is a script that Claude Code can run; any file in that folder counts |
| A Markdown notes file with `allowed-tools` in its frontmatter | Tool pre-approval, depending on the value |

Each of the first three rows is enough to make a version `privileged` unless it is already `remote`. None of them appears in `components`, which omits monitors, LSP servers, workflows, and app settings. The `reach` value counts everything declared, so an empty list is no evidence of `contained`. Such a version could even be `remote` if something else it declares qualifies.

The notes file matters although it is neither a skill nor a command, because the `allowed-tools` check covers every Markdown file. The value is ignored only when it is empty or names nothing beyond `AskUserQuestion`, `TodoWrite`, and `ToolSearch`.

Three other conditions are absent from this plugin but would have the same effect: a hook of any type, settings applied to the member's app, and shell-command syntax in a skill or command. Whatever runs or takes effect does so where the member's session runs, possibly on the member's own computer. Some of it can send data elsewhere, as a hook that posts to a URL does.